**Available balance on the Billing page**

The available balance on the Claude for government Billing page is the credit available in the billing account, the pool that funds one or more organizations in a tenant. The page displays it only if the organization uses self-managed seat tiers and also meets one of two conditions: it manages the account, or it is the only organization on the account. In every other case the page says why no balance is shown.